# Briefing: what structured outputs do, where they run and what they retain

**Purpose.** Structured outputs let a Claude Platform developer obtain a classification that software can use directly. A JSON schema travels with the request, and Claude's response conforms to it. Feedback, for instance, can be sorted into categories that arrive as JSON.

**Availability.** The feature's status is stable, and it is also stable on each of seven platforms:

1. Claude API
2. Amazon Bedrock
3. Amazon Bedrock (bedrock-runtime)
4. Claude Platform on AWS
5. Claude Models on Google Cloud (Anthropic managed)
6. Claude Models on Google Cloud (Google managed)
7. Microsoft Foundry

**Retention.** ZDR stands for zero data retention. Structured outputs are rated "qualified" for ZDR eligibility, and restrictions apply to Covered Models. The qualified terms treat the parts of a request differently:

| Item | Treatment |
|---|---|
| The prompt | Not stored |
| Claude's output | Not stored |
| The JSON schema | Cached for up to 24 hours since last use |

The cache period is counted from the most recent use. If a schema was last used on Monday at 09:00, the 24 hours end on Tuesday at 09:00.

**A second feature under the same terms.** Strict tool use, which means setting `strict: true` on tools, relies on the same grammar pipeline as structured outputs, so the qualified ZDR terms extend to it. With strict tools, the JSON schema is again the only thing cached, for at most 24 hours after it was last used. Prompts and outputs go unstored, and the Covered Models restrictions still hold.